**I'm budgeting for prompt caching on Claude Opus 4.7. What are the write and read rates?**

Prompt caching on Claude Opus 4.7 has three prices, each per million tokens (MTok):

| Operation | Price |
| :---- | :---- |
| 5-minute cache write | $6.25 / MTok |
| 1-hour cache write | $10 / MTok |
| Cache read | $0.50 / MTok |

Compare those with the model's base input price of $5 / MTok. Both kinds of write cost more than ordinary input, and the 1-hour write is the more expensive of the two. A read costs 10% of the base input price on Claude Opus 4.7. That percentage differs by model, so look it up again if you migrate, for example to Claude Opus 5.6, where it is 5%.